**Our Claude Enterprise plan has several seat tiers. Which one does somebody get when invited by API?**

On a plan that draws members from a finite seat pool, the invite takes a seat from the lowest tier that still has one available. The choice is automatic, and `POST /v1/organizations/invites` has no tier parameter to override it. When every tier is full, the request fails with a 400 error; the Admin API does not purchase a seat for you. To recover, add seats through the organization's plan management and then send the same request again. For a large onboarding wave, confirm the seat count beforehand so the later invites aren't rejected.